`event_deltas[]=agent.message` in the query string opts a StreamEvents request in to live previews in the Claude Managed Agents beta. StreamEvents is the SSE (server-sent events) stream of a session's events.

```
GET /v1/sessions/{session_id}/events/stream?event_deltas[]=agent.message
anthropic-beta: managed-agents-2026-04-01
```

With the opt-in, the stream includes the live-preview events `event_start` and `event_delta`. The parameter is optional and also accepts `agent.thinking`. A stream opened without it does not carry those two preview events.